**Q: No `delivery` object means a human wrote the message, correct?**

My review tool for Compliance API remote session transcripts labels every `user` message as human unless it has `delivery`, the object describing how a message arrived in Claude Tag.

**A:** That rule will mislabel messages. In a remote session transcript, a `user` message can come from something other than a person even when `delivery` is absent. Two cases show why. An app that posts through a person's Slack account can produce posts that appear as `user` messages. Claude's answers from that person's own session can also appear under the `user` role.

Change the label so that it doesn't claim human authorship from the role and a missing `delivery` object alone. The remote session endpoints are available only to Claude Enterprise organizations.